While reading debug logs from an auction-house video room, Marek sees that the best available picture quality is reported as 3. He wonders what resolution that number means, and which value to pass for small thumbnails.

In the Zoom Video SDK for Web, quality levels come from the `VideoQuality` enum, which has five values numbered from 0 to 4:

```typescript
enum VideoQuality {
  Video_90P = 0,
  Video_180P = 1,
  Video_360P = 2,
  Video_720P = 3,
  Video_1080P = 4
}
```

So 3 is `Video_720P`, and the top level, `Video_1080P`, is 4. The Stream method `getVideoMaxQuality()` returns a value of this type. When he attaches a thumbnail with `attachVideo(userId, quality, element?)`, he can pick a low level such as `Video_90P` (0) or `Video_180P` (1), and keep `Video_360P` (2) or higher for larger tiles.